An analyst told Sierra's benchmark where to save a run by typing the whole folder path, and the results ended up in a doubly nested folder.

The cause is described in the eval-audit-and-sweep skill's tau2-bench reference, part of the Picking the Right Model workshop in anthropics/cwc-workshops. tau2's `--save-to <name>` takes a slug (a plain name), not a path, because tau2 always writes under `data/simulations/<name>/results.json`. This form is correct:

```
--save-to sonnet_ton_ehigh_tr0
```

This form double-nests the directory:

```
--save-to data/simulations/sonnet_ton_ehigh_tr0
```

The skill also says what the slug should contain: the model, thinking setting, effort level and trial, as in the example above. Each cell of the sweep (one model-and-settings combination) then has a recognizable name per trial, so that reruns of the sweep skip the cells that are already complete.